**We reach Claude through a cloud provider. Is comparing effort levels a beta feature there, and what is its ZDR status?**

Anthropic's effort-comparison example, which sends one prompt at each level of Claude's token-spend setting, has stable status on every platform that it lists:

- Claude API
- Amazon Bedrock
- Amazon Bedrock (bedrock-runtime)
- Claude Platform on AWS
- Claude Models on Google Cloud (Anthropic managed)
- Claude Models on Google Cloud (Google managed)
- Microsoft Foundry

None of these seven entries is marked beta. As for ZDR, the example is marked eligible, with the condition that restrictions apply to Covered Models.